**The four kinds of official Claude API tooling**

Anthropic's official tooling for the Claude API falls into four groups: a command-line tool, client SDKs, a Terraform provider, and libraries and integrations.

The command-line tool is called `ant`. It serves both shell scripts and interactive terminal work, and it offers typed flags and response transforms. Releases come from `github.com/anthropics/anthropic-cli`, where the latest version is `2.24.0`.

Client SDKs are general-purpose clients for the Messages API. They exist for eight languages: Python, TypeScript, C#, Go, Java, PHP, Ruby, and Rust, of which Rust is in beta. Their reach goes past messages, since they also cover Claude Managed Agents and most of the Admin API. The word "most" matters, because Admin API coverage is not complete.

The Terraform provider, `anthropics/anthropic`, handles a different job. It manages Claude Platform resources as code in a declarative style, and workspaces and agents are two examples of such resources.

Libraries and integrations make up the last group. These packages and compatibility layers present Claude inside the API surface of some other framework instead of the Messages API directly, so they are not general-purpose Messages API clients. One is Apple Foundation Models, a Swift package for Apple's `LanguageModelSession` API. The other is OpenAI SDK compatibility, which lets a developer use Claude through the OpenAI SDK surface.